# Install, start, serve: MCP tunnel failures by the moment they occur

Knowing when an MCP tunnel broke narrows down where to look. This guide covers MCP tunnels on Claude Platform, which are in research preview.

## During installation

The setup component exchanges an OIDC JWT through your federation rule to reach the Tunnels API. A rejected exchange traces to subject, audience, issuer, JWKS or lifetime, as with any Workload Identity Federation exchange. Audience deserves a close look on Helm: the chart uses the schemeless `api.anthropic.com` unless told otherwise. For a rule whose audience is `https://api.anthropic.com`, give `api.wif.audience` that same string.

On Helm the component is a pre-install hook Job, which remains after failing so that you can inspect it:

```bash
kubectl logs job/mcp-tunnel-setup -n mcp-tunnel
```

## When the proxy exits

| Exit message | Reason | Correction |
| --- | --- | --- |
| `cannot unmarshal !!seq into map[string]string` | `routes` is written as a YAML list. | Write it as `routes: { name: http://host:port }`. |
| `open /data/tls.key: permission denied` | A non-root container meets a `0600` key. | Run `chmod 644 data/tls.key`. |

## While serving requests

A request can fail at three layers, which you diagnose in this order:

1. The outbound connection from your stack to the tunnel edge.
2. The inner TLS session from Anthropic to your proxy.
3. Routing and IP validation from the proxy toward the upstream MCP server.

One log line that belongs to the third layer is `IP validation failed: <ip> is not a private address`. It reports that the upstream MCP server resolved to an address outside RFC1918, the private ranges that the proxy dials by default.